Early turns of a Claude API message thread (beta) may go uncached even though caching was requested. Consider a brief system prompt, no tools and two one-line messages. Nothing is cached until the whole conversation, counted along with `system` and `tools`, grows to the minimum cacheable length. The setting that asks for caching turn by turn is the top-level `cache_control` field, for example `cache_control={"type": "ephemeral"}` in Python. Keep sending it with the same value on every request of the thread.